An insurance-quoting platform asks a customer to host its own Amazon S3 bucket for Claude data. The customer's engineer offers to hand-write one broad IAM role for Anthropic, thinking it simpler than a long template.

Enterprise Frontier Safeguards (EFS) uses a different design. Its CloudFormation template creates a separate role for each purpose, named `anthropic-efs-${RoleDigest}-<purpose>`, where `RoleDigest` is a 20-character value belonging to one organization id, user profile ID and bucket name. With any other digest Anthropic cannot find the roles. Five of the seven roles end in:

- `-ingest`, for writing
- `-read`, for reading
- `-maintenance`, for maintenance
- `-media-erasure`, for erasing media
- `-verify`, for "Test setup" and later checks

Each role has its own policy limited to that job. Every stack contains all seven, used or not. The engineer should run the file from the Claude Console's **Connect storage** dialog box as it is, and leave the roles unedited afterwards.